Rahul's chat app has reached the last stretch of logging in to a protected MCP server over HTTP. The user approved access and a short code came back, but sending that code to the MCP server is getting him nowhere.

The authorization code is meant for the authorization server. In the final steps of the MCP authorization flow (specification version 2026-07-28), after validating the `iss` value from the callback, the client sends a token request to the authorization server with `code_verifier` (from the PKCE parameters it generated earlier) and `resource`. The authorization server returns an access token, and possibly a refresh token. The access token is what the client attaches to its MCP request to the MCP server, which answers with an MCP response. MCP communication then continues with the valid token.